**Questions and answers: Workspace geography and privacy settings in the Claude API**

*Which call shows these settings for one Workspace?*
Use Get Workspace, a beta operation in the organization workspaces group of the Claude API. Send `GET /v1/organizations/workspaces/{workspace_id}` and replace `workspace_id` with the Workspace's ID string. The returned Workspace object includes both `data_residency` and `inference_data_privacy`.

*Where is `workspace_geo`?*
It is inside `data_residency`, next to `allowed_inference_geos` and `default_inference_geo`. In the endpoint's example response, `workspace_geo` is `"us"`, `default_inference_geo` is `"global"` and `allowed_inference_geos` is `"unrestricted"`. The example thus shows `workspace_geo` and `default_inference_geo` holding different values on the same Workspace.

*Where is the human review setting?*
Look under `inference_data_privacy`, in the member `human_review`. The example response gives it a `type` of `"disabled"`.

*What else does `inference_data_privacy` contain?*
It has two storage members, `safeguards_storage` and `transcripts_storage`. Each holds a `type`, and the example shows `"internal"` for both.

*Do the two objects have the same shape?*
In the example response they differ. The members of `data_residency` hold their values directly, as in `"workspace_geo": "us"`. The members of `inference_data_privacy` wrap their values, as in `"transcripts_storage": { "type": "internal" }`. Parsing code needs one more step to reach a value in the second object.